**`"thread": {"type": "create"}` after a fallback turn: contents and options**

`"thread": {"type": "create"}` starts a new Claude API message thread (beta), and it is the required next step when server-side fallback had another model write a response. The request holds the whole conversation, the fallback model's response included, followed by your next message. It keeps the `server-side-fallback-2026-07-01` beta header. From there you have two options: resend `model`, `fallbacks`, and the other parameters as they were, or open the thread on the fallback model itself.